Sometimes the backup model's answer fits the conversation and you'd like the remaining turns to come from it as well. With Claude message threads (beta server-stored conversations on the Messages API, header `message-threads-2026-08-12`), this takes a second thread, because each thread is bound to one model. The second thread's create request names the backup model as `model` and has no `fallbacks` field. To learn which model to name, inspect the response produced by the server-side fallback: its `usage.iterations` has a `fallback_message` entry that holds the model.